Route plans for a courier company come from an agent that runs on a self-hosted Claude Managed Agents server. The team wants each job to stop at a set cost, but its server calls the model under an ID the team defined itself, and finance also wants the hours a session runs to show up in the total.

Session budgets handle the cap. On a self-hosted server, a budget is measured against the server's own prices, and out of the box those are Anthropic's list prices as of the release that was installed. Both of the courier's wishes call for custom prices: a budget works with your own model ID, and counts running time, only after you set your own prices on the server. When entering the amount, remember that it is in cents, so "500" means $5.